"I removed that key from my shell history and the CI settings, so it's gone," reports a DevOps engineer at a meal-kit company. Months earlier the engineer had supplied the key while installing, with Helm, the software that connects Claude to the recipe service.

The key was a Tunnels API key, and a copy still exists. When an MCP tunnel for Claude Enterprise is installed with that key, Helm records it in its release history Secrets. It stays recoverable from the cluster until it's revoked.

Revocation is therefore the fix. Before starting a migration from the research preview, ask an Owner (Owner or Primary Owner) to revoke the key through **Manage keys** under **Tunnels API** in **Organization settings > Tunnels**. Repeat the request after each later use of such a key.